Every month, an Admin at a consulting firm on Claude Enterprise analyzes how the research team uses Claude. She keeps her list of questions in a text file and pastes them into the form one by one each time.

Custom templates in Claude smart reports replace that file. A custom template saves her questions and her custom insights, which are questions Claude answers for every analyzed session and the report counts, so she can reuse them in future reports.

While creating a report in **Analytics > Smart reports**, she sets up the questions and custom insights, then clicks "Save as template" under **Report template**. Before running a later report, she can select the template she saved in place of a pre-built one, and still customize its questions. Questions about restricted topics, such as political views or personal life, can't be asked, whether customized from a template or written from scratch.